**Q: Canvas settings first, artboards second in `k12-lesson-differentiation`. Correct?**

Correct. When Anthropic's `k12-lesson-differentiation` skill has Claude fill in a lesson's Design canvas, the settings are written first. They cover three things: the full list of artboards in order, the canvas pages (one per document, each named for its document), and which canvas page the canvas opens on. An artboard here is a single printed US-Letter sheet. Once the settings are written, Claude writes the artboards themselves in one batch per document, placing each artboard on the canvas page of the document it belongs to.